`agents.update()` creates a new version in Claude Managed Agents (beta), but two kinds of reference keep pointing at the old one. The first is a version pinned in client code, which has to be changed to the new version. The second is an entry in another agent's `subagents.predefined_agents` or `workflows.predefined_agents`. That entry holds its listed version until the agent that lists it is itself updated with the list sent again, naming either the new version or no version.